**Telling a disabled cloud session from an unreadable policy in Claude Code**

Three Claude Code messages about cloud sessions look alike but describe different situations. Text beginning `Cloud sessions aren't available:` and continuing with why the organization's policy couldn't be loaded signals a loading problem. `Couldn't verify your organization's policy for cloud sessions` signals that verification did not succeed. Only `Cloud sessions are disabled by your organization's policy` says the feature is turned off. All three are command-line errors rooted in the organization's policy for cloud sessions.